An older stack that now points at your new bucket is urgent. It shows that a CloudFormation deploy with a modified `RoleDigest` changed another bucket's stack, so stop all commands and contact your Anthropic account team immediately. This can surface when Enterprise Frontier Safeguards (beta) **Test setup** can't assume the verify role on Amazon S3. An older stack naming some other bucket should stay untouched while you run the Claude Console dialog's command for yours. "Older" means created before your first deploy for this bucket, and the bucket is shown in `BucketName` on the **Outputs** tab.